**A key is pressed once when several presses were requested**

If a Claude computer use agent asks for multiple presses of a key and only one happens, check whether your handler discards unknown fields. Code carried over from the earlier beta tool versions may skip a count that `computer_toolset_20260801` allows on keypress calls. That count is optional and can be anything from 1 through 100. Update the handler for the `key` member so that it reads and applies the field, which is named `repeat`.